**How to use four Claude Code additions from the week of December 14–18, 2026**

Each of these procedures has a precondition, which is given as its first step.

**Select text or follow a link without the mouse**

1. Work in Claude Code's fullscreen mode, with nothing typed at the prompt.
2. Press Shift+Left. A cursor appears, and you can select text from it.
3. Press Ctrl+] to open the link under the cursor.

**Attach a note to a permission answer**

1. Run Claude Code in screen reader mode.
2. When a permission prompt appears, select one of its options.
3. Press Tab to add your note.

**Look at changes one repository at a time**

1. Have more than one repository in the session. One may have been added with `/add-dir`, or the session may have started in a folder holding several repositories, where `/diff` now works too.
2. Type the command:

```
/diff
```

3. Each of the session's repositories appears in a tab of its own.

**Put a copy of the session in Claude Desktop**

1. Be signed in to Claude Code with an API key or a Console account.
2. Type the command:

```
/desktop
```

3. Answer the question that follows. The command asks before it copies anything to Claude Desktop.